A freelance bookkeeper is tailoring a plugin to his practice and wonders whether the apps he relies on have ready-made connections, and how anyone would look that up.

The cowork-plugin-customizer skill, in Anthropic's anthropics/knowledge-work-plugins repository, describes a tool for this called `search_mcp_registry`. It searches the MCP directory, the listing of MCP servers (connectors) available to link with a plugin. Its input is an object with one field, `keywords`, which holds an array of search terms:

```json
{ "keywords": ["array", "of", "search", "terms"] }
```

A search for his mail apps could use the skill's own email keywords:

```json
{ "keywords": ["gmail", "outlook", "email"] }
```

A call to `search_mcp_registry` returns up to 10 results, so the bookkeeper would see at most ten candidate connectors from one search.